**Q: How does `/privacy-legal:pia-generation` decide whether an assessment is even needed?**

That is Step 0 of the skill, which belongs to the privacy-legal plugin in Anthropic's claude-for-legal repository. Claude is told to make two checks before drafting a Privacy Impact Assessment (PIA).

First, it checks the trigger criteria in the plugin's config CLAUDE.md, which are the team's house answer. Second, it researches the currently operative mandatory-assessment triggers for each regime in the regulatory footprint. The skill names GDPR/UK GDPR DPIA (data protection impact assessment) triggers, CCPA/CPRA risk-assessment triggers, other US state data-protection assessment triggers, and sectoral regimes. The research is required in addition to the house check, so the team's own criteria do not replace it.